A performance analyst covering an international equity fund has to explain why it trailed its benchmark. The board wants to know whether the gap came from how money was spread across the market, from which stocks were picked, or from exchange rates.

Brinson attribution answers that three-part question, and the Omega Point connector for Claude provides it. In the connector, Brinson attribution measures allocation, selection and currency effects versus a benchmark. Those three effects line up with the board's three possible explanations. The analyst, signed in with his own Omega Point credentials, asks Claude in plain language for a Brinson attribution of the fund against its benchmark. Omega Point states that the answers Claude returns through the connector are deterministic and tie out to its platform.